**Q: If I connect Mailchimp, will marketing-monday start drafting and sending campaigns for me?**

It will not. In the marketing-monday skill of Anthropic's Small Business plugin, Mailchimp is read-only for this brief, so nothing is drafted or sent from it. What Mailchimp contributes is the email channel in Step 1: campaign analytics with revenue attribution, plus audience-growth numbers. The revenue that Mailchimp attributes to email is reported as the email channel's own claim, shown beside the platform and CRM numbers and never blended into one figure. One technical detail applies to the connector: its `get_capabilities` call needs `user_request` and a `category`.